A limit that varies by organization, platform or enabled feature cannot justify a non-blocking plan-time error in the Anthropic Terraform provider, because the corresponding apply must fail for every user. Reviewers also need proof that the apply really fails on the base branch. The pull request supplies it either by giving the configuration and the error the API returns or by including a test that pins the failure. Both requirements are among the checks that the repository's REVIEW.md attaches to its allowed case of an error moved from apply to plan.